**I selected last month on the Claude Code Review analytics page and the cost card has no number. Is it broken?**

It isn't broken. The **Code Review cost** card at claude.ai/analytics/code-review shows what your organization has spent on Code Review so far this month, and it displays an amount only when the current month is selected. With last month selected, the card has no amount to show. Switch the selection to the current month to see the figure.

The card also isn't an invoice. Cost figures on the Code Review analytics dashboard can differ from what you are billed, so check your Anthropic bill for invoice-accurate spend on Claude Code's pull request reviews.